A developer building a tutoring service on a Model Context Protocol (MCP) server has an idea: once a learner fetches the "lesson one" template, the server will quietly start offering "lesson two" on that learner's connection only.

MCP specification version 2026-07-28 rules this design out. The templates are prompts, and a server that declares the `prompts` capability MUST answer `prompts/list` requests with the set of prompts currently available to the requesting client. That set MAY be empty, as on a new server with no lessons published, and it MAY change over time, as when he releases a new lesson. It MUST NOT vary per-connection or as a side effect of other requests on the connection, so fetching lesson one cannot unlock lesson two there. The set MAY vary by the authorization presented on the request, because credentials are per-request input.